# Decision guide: wording a sweep recommendation

The eval-audit-and-sweep skill, from Anthropic's "Picking the Right Model" workshop, ends a sweep of models and inference parameters with a recommendation. A *cell* here is one model with one thinking and effort setting.

**Which numbers are available?** The skill's example `run_cell` wrapper returns `pass_rate` (passes / n), `cost_per_task` (cost / n), `cost_per_success` (cost / passes), `secs_per_success` (seconds / passes) and `p50_latency` (`sorted(lats)[n // 2]`). A cell that passes nothing shows `float("inf")` on the two per-success metrics.

**How long should the recommendation be?** One or two sentences, with no table. The skill gives this sample wording as a pattern to follow:

> For this eval, `claude-sonnet-4-6` with `effort=medium` and thinking off reaches the same 94% pass rate as Opus at roughly one-third the cost per success ($0.021 vs $0.068) and half the latency. Consider Opus only if the 6% it additionally solves are disproportionately high-value.

**What if two cells are genuinely tied?** Say that they are tied and name the tiebreaker, which is usually latency or the user's cost sensitivity.

**What if the cheapest model already hits the ceiling?** State that explicitly. The skill calls it "the most actionable finding a sweep can produce."

**What if the gap between cells is small?** Compare it with the noise floor. With 20 tasks, a single task moves the pass rate by 5 percentage points, so a smaller difference usually means nothing.

**When is the noise floor reported?** Always. It goes alongside the headline result, whichever of these cases applies.